A spreadsheet is how a small museum's developer tracks the agent setups behind its audio-guide scripting tool, and it has drifted out of date. A PHP maintenance command that asks the platform directly would be more reliable.

The Claude PHP SDK has the needed calls for Managed Agents (beta). Environments, the configured places where sessions run, are managed through four methods on `$client->beta->environments`, and sessions have their own delete call:

```php
$environments = $client->beta->environments->list();
$env = $client->beta->environments->retrieve($environment->id);
$client->beta->environments->archive($environment->id);
$client->beta->environments->delete($environment->id);

$client->beta->sessions->delete($session->id);
```

`list()` returns the environments and `retrieve()` fetches one by its `env_` ID, which replaces the spreadsheet. `archive()` leaves an environment read-only while existing sessions continue. `delete()` on an environment is allowed only when no session references it. The final line removes a single session by its ID.